Status `idle` on a dynamic workflow run's thread is not a finish line in Claude Managed Agents (beta), because an idle run thread can pick its work back up. The dependable marker is `session.thread_status_terminated`, delivered on the primary stream. That event has a narrow meaning: the thread is done. It leaves open whether a result was returned, and the result passed from the thread to the workflow isn't captured in any event.